When 10,000,000 input tokens per minute for Claude Opus 5.6, the Scale tier's standard limit on the Claude API, is not enough, the next step is to contact sales by way of the Rate limits page in the Claude Console. Customers on Claude Platform on AWS or Claude Models on Google Cloud (Anthropic managed) instead use **Request higher limits** on that page when it appears. Limits beyond Scale belong to the Custom tier.